An HR specialist has two jobs for the same model. One is a full onboarding program to be built from start to finish. The other is a long series of simple edits that she wants back quickly.

Claude's effort setting lets her tune Claude Fable 5 for each job in Claude Cowork. At higher effort, Claude Fable 5 plans more before it kicks off a job and checks in more throughout its run. Anthropic advises keeping effort higher for complex or multi-step projects that Claude is expected to complete from beginning to end, such as her onboarding program. Lower effort gives a faster response while still drawing on Claude Fable 5's intelligence. Anthropic suggests considering it for tasks that need frontier judgment but not deep exploration, such as agentic runs made of many easy steps, or work whose result is easy for Claude to check.